**Decision Guide: The Criteria Attention Used to Choose and Assign Models**

Attention, which builds AI agents for sales administration, tested several leading models before selecting Claude. Its criteria, recorded in Anthropic's case study, can be read as a sequence of questions. The findings are those of Attention and the case study, and they concern Claude Haiku, Sonnet and Opus in versions that the case study leaves unnamed.

**Is a transcript enough?** Attention decided early that it was not. Stewart White, its VP of Growth, said that sales teams "did not need more text; they needed action."

**Will performance hold as data grows?** White described needing a massive context window (the text a model can consider at once) with no degradation in performance as data volume increased.

**Will reps use what the model writes?** This question settled the decision, because robotic-sounding output goes unused. "In sales, tone is everything," White said. He called Claude "the only model that consistently produced warm, empathetic, and human-sounding outputs right out of the box."

**Does the model catch subtext?** A prospect who says "we're evaluating options" is signaling something other than one who says "we're not in a position to move forward this quarter." The case study reports that Claude consistently did better than alternatives at understanding intent.

**Does each task need its own pipeline?** For Attention the answer was no. Claude's precise adherence to complex system prompts let engineers cover a wide variety of sales tasks without building separate pipelines.

**Which model handles which task?** Attention integrated Haiku, Sonnet and Opus and picked among them per task on two grounds, complexity and latency requirements. Integration into the core scoring pipeline took under two weeks.